**Rate limits on Claude token counting**

Anthropic does not charge for the Claude API's token counting endpoint, `messages/count_tokens`. The endpoint takes the same structured inputs used to create a message and returns `input_tokens`, an estimate of how many tokens the request would consume as input. Although counting is free, it is not unlimited: a ceiling expressed in requests per minute (RPM) applies, and the usage tier sets its height.

| Usage tier | Token counting RPM |
| --- | --- |
| Start | 5,000 |
| Build | 10,000 |
| Scale | 20,000 |

Each step up the table doubles the allowance, so Scale permits four times as many counting calls per minute as Start. A team whose traffic outgrows its tier's figure can request higher limits.

This ceiling belongs to token counting alone. Message creation has rate limits of its own, and the two are independent in both directions. An application that counts a prompt and then sends it draws once on the counting limit and once on the message creation limits; the counting call takes nothing from the capacity for creating messages. Heavy message traffic likewise leaves the counting allowance untouched.

That separation makes it practical to measure a prompt before committing to it. The returned number serves two checks. The first compares it with the model's context window, the amount of content the model can hold for a request, to see whether the prompt fits. The second compares it with what the usage tier allows, so that the application stays inside its limits. In both checks the figure is an estimate, and the input tokens used when the message is created can differ from it by a small amount.